Claude Desktop v20.3155.1 was published on 2026-12-24 and bundled Claude Code 2.1.358. Its release notes reach beyond that one build. They also cover v20.3155.0, which was published earlier the same day, and they apply to v20.3155.2, the update to 20.3155.1 that followed on 2026-12-28. Both of those builds carried the same bundled Claude Code version, 2.1.358.